**Deprecated Opus 4.5, retired Sonnet 4.5**

Claude Opus 4.5 and Claude Sonnet 4.5 have different statuses on Anthropic-operated platforms: the first is deprecated and the second is retired. All requests to a retired model fail. Partner-operated platforms decide their own retirement schedules, so these statuses describe Anthropic-operated platforms only. For Messages API code that uses a prefill (a developer-written `assistant` message at the end of `messages`), the migration has a catch. Neither model's recommended replacement accepts a prefill.